**Claude Desktop's cloud move of scheduled tasks: no prompt**

Claude Desktop's move of scheduled tasks to the Claude Enterprise cloud is a background operation. When a user can run tasks in the cloud and the organization doesn't have the HIPAA configuration applied, Claude Desktop can relocate that user's active scheduled tasks in the Claude tab without requesting permission. The user learns of it only afterward, when the change shows in the app. Tasks migrated from a cloud provider setup of Claude Desktop are included.